**Which plugins were added to an agent proxy profile?**

Plugins attached to a Claude Code agent proxy profile (a reusable access-policy bundle) by an update are reported as sorted identifiers such as "plugin_01HX...", with a limit of 100 entries. An empty result does not prove that nothing was added: organizations using customer-managed encryption keys can see an empty list, as can cases where that status is unknown. An update that added no plugin produces an empty list too. In the Claude Compliance API (`GET /v1/compliance/activities`), the field is `plugin_ids_added` on `ccr_agent_proxy_profile_updated`.